**Planning memo: moving a Claude API workload from kubeadm to Amazon EKS**

Our inference service authenticates to the Claude API with Workload Identity Federation (WIF), in which Anthropic trusts tokens signed by an OIDC issuer that we register. Changing clusters changes the issuer, so this memo lists what to settle before the move.

**The issuer.** On a self-managed cluster (kubeadm, k3s, OpenShift or an on-premise distribution), the cluster API server is the issuer. Its `--service-account-issuer` flag has to be configured. Most distributions set it by default, and kubeadm typically uses `https://kubernetes.default.svc.cluster.local`. On AWS EKS we register the provider-managed issuer URL instead, and the same holds for Google Cloud GKE and Azure AKS. Should the new cluster run SPIRE, the SPIRE OIDC Discovery Provider becomes the issuer in place of the API server. A provider outside that list would use whatever issuer URL its cluster reports.

**The signing keys.** Anthropic needs the issuer's JWKS (its key set) to validate signatures, and it can get it in two ways. Today we register keys in `inline` mode. If the new issuer is publicly reachable, we should use this setting instead:

```json
"jwks": {"type": "discovery"}
```

Without inline keys, the JWKS endpoint must be reachable from the public internet over HTTPS on port 443.

**Access and tooling.** Whoever does the work needs permission in the Claude Console to create service accounts, federation issuers and federation rules for our organization. For a self-managed cluster, the path is Workload identity (`platform.claude.com/keys/workload-identity`), then **Connect workload**, then the **Kubernetes** tile. That wizard registers the issuer, creates a service account and creates a rule, and the Admin API accepts the same values. EKS has its own AWS provider guide for locating the issuer URL.